While browsing her veterinary group's list of Claude add-ons, the practice director spots a scheduling helper made by a receptionist who left last spring. It describes a booking process the clinics dropped, and staff still have it because items shared by departed members keep working.

As an Owner of a Claude Team or Enterprise organization, she can act on that single item directly. In **Organization settings**, she opens it from the **Inventory** tab of **Plugins & skills**, or from the **Plugins** page if her settings use that layout. The item's page offers two actions, **Stop sharing** and **Delete**, and she selects the one she wants.

For a wider cleanup, the same tab or page shows a notice counting former members who still share items. Its **Review** option lets her stop sharing all of one person's items at once.